A user who misspeaks or changes their mind after dictating a prompt in Claude for iOS or Claude for Android does not have to send it. Instead of tapping the arrow icon, which would submit the spoken prompt to Claude, they can back out of the dictation with nothing sent by tapping the "X" icon.